**I run a novel and a garden plan as separate Claude projects. Will what Claude remembers from one leak into the other, or into my regular chats?**

The two projects don't share memory with each other, but each connects to your regular chats by default. Every Claude project has its own memory. While you work in the novel project, Claude uses that project's memory alongside your memory from chats outside of projects, but not the garden project's memory. New memory is saved to the project you're in, and if memory is turned on, Claude can reference it in chats outside of projects too.

To keep a project's memory fully separate, go to the project's page and turn off "Use account memory" under Memory.